The outreach-composer skill in Anthropic's Small Business plugin lists four cases in which outreach stops entirely. If the recipient replied, it stops and hands the conversation to the business owner. If they asked to be removed, it stops permanently and records the request. If the email hard-bounced, it stops and marks the contact bad so that no other skill retries it. If four touches (individual messages) brought no engagement, it stops, on the grounds that a fifth does not convert and just annoys.